The value of the `fileSuggestion` setting in Claude Code is an object with two fields. The `type` field is always `"command"`, and the `command` field holds the shell command to run. Once the setting is saved, type `@` followed by part of a path in the prompt, and the suggestions come from your command's output instead of from the built-in file suggestion.

```json
{
  "fileSuggestion": {
    "type": "command",
    "command": "~/.claude/file-suggestion.sh"
  }
}
```